`github.com/invopop/jsonschema` is a Go package that can turn a tagged struct into a tool input schema for the Anthropic Go SDK. Its reflector reads the struct, and two parts of the result fill an `anthropic.ToolInputSchemaParam` for the Claude API:

```go
type GetCoordinatesInput struct {
	Location string `json:"location" jsonschema_description:"The location to look up."`
}

func GenerateSchema[T any]() anthropic.ToolInputSchemaParam {
	reflector := jsonschema.Reflector{
		AllowAdditionalProperties: false,
		DoNotReference:            true,
	}
	var v T
	schema := reflector.Reflect(v)
	return anthropic.ToolInputSchemaParam{
		Properties: schema.Properties,
		Required:   schema.Required,
	}
}
```

Calling `GenerateSchema[GetCoordinatesInput]()` yields the value for a tool's `InputSchema` field.